**Can Claude handle the people side of Vani too, like setting up a new workspace, adding teammates and sharing it?**

The Vani by Zoho plugin in the Claude marketplace lists tools for that area. For Spaces, which are Vani workspaces, it names createSpace, createSpaceMembers, createSpaceRequest and acceptSpaceRequest. For teams it names createTeamMember, createTeamRequest and acceptTeamRequest. Two more tools complete the group: createEditionMember for membership and createExternalShare for sharing. Requests come in matching pairs, with a create tool and an accept tool for both Spaces and teams. These tools fit the listing's summary, which includes managing Spaces in Vani alongside creating diagrams and visualizing workflows.